Copying text from supplier websites into a chat, then clicking through each order page himself, takes up most of a purchasing clerk's morning. He would rather have Claude work on the pages directly. Claude in Chrome fits: it is the browser extension that lets Claude browse and act on web pages on the user's behalf.

On a Claude Enterprise plan, access can be controlled with custom roles, which are permission sets that apply to members whose role is set to "Custom." If the clerk is such a member, one of his custom roles must grant the Claude in Chrome capability. An Owner, a Primary Owner, or someone whose custom role has Identity & Access set to "Can manage" can toggle it on in Organization settings > Roles. The feature must be enabled at the organization level first.